A data engineer's Claude Code sessions run on self-hosted runners and need to call her company's services on AWS. She has been creating access keys for them by hand and would prefer to rely on an identity that a machine already has.

The self-hosted Agent Proxy, in public beta and requiring Claude Tag, supports this. It runs on its own machine or pod in her network and adds credentials to allowed requests. On AWS or Google Cloud, it can sign requests or get tokens as the cloud identity of the machine or pod it runs on.

Calls that use this identity can return secrets or credentials to the session, for example when the host being called is a secret store. She should keep secret stores and other risky hosts out of that identity's entry in the secrets file, the YAML file on the proxy's machine.